The broker flow is one of three in-app Entra ID sign-in flows in Claude Desktop on 3P with Microsoft Foundry, and it is the only one with per-device requirements. It signs the user in through the operating system's native Microsoft identity broker, so every device must meet the platform requirements of the OS identity broker. The other two flows, device code and browser, need no per-device preparation.